**Two setup tokens, two rounds of checking**

If two setup tokens were created for a Claude Enterprise MCP tunnel, the revoke-and-check routine runs twice; if none was ever created, it doesn't run at all. Any certificate authority (CA) added with a token stays on the tunnel after that token is revoked. The engineer therefore prints the CA fingerprint of all installs, counting those that are stopped or that share a host or cluster. An Owner then matches the results against the tunnel page's **Certificates** list.